**Jamf's AI Department Scorecard**

The AI Department Scorecard is an interactive dashboard that Jamf, the Apple device management and security company, built with Claude. Construction took roughly eight hours. According to Anthropic's case study on Jamf's Claude Enterprise rollout, all 16 of the company's department leaders were reviewing the scorecard every week at the time of writing.